**Q: I'd like to leave strict sandbox mode on, but then Claude can't build my app. Does that mean simulator testing is off the table?**

No, you can still test by splitting the work. In Claude Code Desktop on macOS, with Bash sandboxing and strict sandbox mode on, Claude's iOS Simulator tools refuse to build, run, or open URLs. Interacting with an app that is already running still works.

First, run your app on a simulator from Xcode yourself. Then ask Claude to tap, type, and take screenshots on that simulator. For example:

```text
My app is running on the iPhone 17 simulator. Tap through the settings screen and take a screenshot.
```

The iOS Simulator pane, which shows the simulated device next to your conversation, is in public beta.